**Q: I just installed Anthropic's product-management plugin and assumed the stakeholder-update skill was only for writing status emails. A coworker told me it also has advice on running meetings. Is she right?**

She is. Under its Meeting Facilitation heading, the stakeholder-update skill covers four kinds of meeting: the stand-up or daily sync, sprint or iteration planning, the retrospective, and the stakeholder review or demo. Each one gets the same three-part treatment, with a stated purpose, a format to follow, and a list of facilitation tips. The retrospective entry, for instance, gives the purpose as reflecting on what went well, what did not and what to change, then lays out five steps and tips such as limiting action items to 1-3.